`reinitialize()` is a method on the TypeScript Agent SDK's `Query` object that re-sends the `initialize` control request to the running Claude Code CLI. It returns a fresh result rather than the cached one from the first connection. Its purpose is recovery after a transport gap, such as reattaching to a session after a disconnect, so that pending permission requests reach the `canUseTool` callback again. A request whose response was lost gets dispatched again, so the callback should be idempotent per request ID. The method requires Claude Code v2.1.195 or later.

```typescript
reinitialize(): Promise<SDKControlInitializeResponse>;
```